**How do I know the newly added server's route works?**

You applied a route such as `docs: http://docs-mcp.example.corp:8080` to a Claude Enterprise MCP tunnel, and an Owner clicked **Add** for the matching custom connector in claude.ai. Both parts of adding the MCP server are complete, and what is left is confirmation that the route functions. The check for that is to test the tunnel with a tool call.